The claim that T. Rowe Price began its Claude deployment with "the people who pick the securities", whereas most enterprise AI deployments "start with the back office", appeared on September 10, 2026, when the investment firm's expansion of Claude was announced. It is the view of an Anthropic executive: Peter Nolan, the company's Head of Asset and Wealth Management.